# Decision guide: what to read for each level in `sources.enabled`

In the Anthropic Terraform provider, the `anthropic_beta_claude_tag_slack_channel` data source reads a Slack channel set up for Claude Tag. Its `settings.enabled` value says whether Claude is on, and the nearest settings level that sets it decides. The read-only `sources.enabled` attribute identifies that level. It has six read-only nested attributes, and `sources.environment_id` has the same six: `default`, `slack_channel`, `slack_default`, `slack_grid_channel`, `slack_parent_channel` and `slack_workspace`. The field to read next depends on the level.

**If the level is `slack_channel`,** read its `slack_channel_id`, the channel's identifier, which starts with `slch_`.

**When the value comes from `slack_parent_channel`,** read `sources.enabled.slack_parent_channel.slack_channel_id`. It identifies the parent channel and also starts with `slch_`.

**For `slack_workspace`,** read `sources.enabled.slack_workspace.slack_workspace_id`. This workspace identifier starts with `slws_`, which distinguishes it from Slack's own workspace identifiers, which start with `T`.

**With `slack_grid_channel`,** go one step deeper. This level carries a nested `slack` block holding Slack's own identifiers for the channel under another workspace. In `sources.enabled.slack_grid_channel.slack`, `channel_id` starts with `C` or `G` and `workspace_id` starts with `T`. The `slack_grid_channel` level under `sources.environment_id` carries a nested `slack` block too.

**For `default` or `slack_default`,** the documented schema offers no further field to read. It lists no nested fields for either level, under `sources.enabled` or under `sources.environment_id`.

These questions matter most when the data source is read with `include_inherited` set to `true`. In that case `settings` holds what applies in the channel after the levels above it are taken into account, and every member of `sources` names a level. When `include_inherited` is `false` or left out, `settings` holds what the channel itself stores.